OneLogin SSO setup for Claude has prerequisites on both sides of the connection. In Claude, the person configuring single sign-on needs the Owner or Primary Owner role on a Team or Enterprise plan, or the Admin role in a Console organization (which must have a parent organization). In OneLogin, Super User access is required. The company's domain must also be verified in the Claude organization's settings before the OneLogin configuration begins.